When incoming customer support tickets pile up, two steps have to happen for each one: it must be classified, and it must be routed. Claude can be used for both steps at scale. A team taking on this project can look up best practices for classifying and routing support tickets with Claude in the Anthropic use-case guide titled "Ticket routing."